**Commit message: make planner subagent versions explicit**

This commit changes the `multiagent_20261001` settings of our `anthropic_beta_agent.planner`, a Claude Managed Agents agent defined with the Anthropic Terraform provider. The list below is `subagents.enabled.predefined_agents`, the agents that the planner can delegate to.

```diff
 predefined_agents = [
+  { self = {} },
-  { agent = { id = anthropic_beta_agent.researcher.id } },
+  { agent = { id = anthropic_beta_agent.researcher.id, version = anthropic_beta_agent.researcher.version } },
-  { agent = { id = anthropic_beta_agent.estimator.id } },
+  { agent = { id = anthropic_beta_agent.estimator.id, version = 2 } },
 ]
```

**Why add `self`.** The planner needs to split large jobs among copies of itself, and a `{ self = {} }` entry allows that.

**Why touch the other entries.** Inserting a line at the top shifts both entries down. An entry with only an `id` takes its agent's latest version when first applied and again whenever its position changes. Between those events it stays put, even if the agent publishes a new version. The estimator is at version 3, which we haven't tested with the planner, so the insert alone would have upgraded it.

**New behavior.** The literal `2` pins the estimator. The researcher entry now references the resource's `version`, so any apply that changes the researcher also updates this list.

**Not changed.** Other references without a `version` follow different rules. The planner lists a skill in `skills` with no `version`, so it uses that skill's latest version. The `anthropic_beta_deployment` that runs the planner also omits `version`, so it stays on its current planner version after this apply publishes a new one. A follow-up commit will move the deployment.